An organization's own circumstances can limit how it answers an individual's request about personal data. If the data is under a legal hold, deletion is not possible. Certain categories, financial and employment records among them, may have to be kept for mandatory periods set by regulation. Granting the request might also harm the rights of other people. Litigation hold, regulatory retention and third-party rights are the labels that the compliance-check skill in Anthropic's Legal Productivity Plugin gives these three considerations.